**Claude apps gateway question: a developer sits in several groups with pooled budgets. How do I control whose budget gets charged first?**

Two gateway settings handle this, both added in Claude Code 2.1.319: `admin.pooled_conflict_rule` and `admin.pooled_priority_order`. They address exactly the overlap you describe, where one developer belongs to more than one group and each group has a pooled budget. Through these settings, the operator of the Claude apps gateway sets which pooled group budget pays first for that developer. Since they arrived in 2.1.319, plan on running that version or a newer one before configuring them.